A two-person studio runs two Model Context Protocol (MCP) servers for its game assets, one in TypeScript and one in Python. They want the clients to see a server error, not a fresh login prompt, whenever the login service can't answer questions about a token.

Both servers validate opaque tokens by token introspection inside a verifier, the token-checking code they give the MCP SDK. If introspection fails, the verifier should throw, and the client then gets a `5xx`. This matters because a `401` makes the client sign the user in again.

The details differ by language:

- With the MCP TypeScript SDK, throw an error that isn't an `OAuthError`.
- With the MCP Python SDK, raise an exception instead of returning `None`.

This applies when the introspection endpoint is unreachable or returns an error, including a `401` for the server's own credentials.